Sizing a reply limit from the typical turn seems sensible to a developer of a warehouse-robotics test-fixing agent, whose sampled replies are all short. The output cap, the per-turn token limit, matters only for the rare long turn, which a small sample can miss.

Anthropic counted turn lengths in repository-task agent runs with the cap at 128,000 tokens:

| Model | Turns over 16,384 tokens | Turns over 64,000 tokens |
| --- | --- | --- |
| Claude Opus 5.5 | 0.56% | none (longest about 61,000) |
| Claude Fable 5.1 | 0.46% | 2 of 14,331 |
| Claude Fable 5.2 | 1.7% (303 of 17,750) | 7 |

The Claude Fable 5.2 counts include turns of attempts that were canceled and run again. A 64,000-token cap would have fit every Claude Opus 5.5 turn in that run. The developer should record turn lengths under a high cap and size the limit from the longest ones.